EFS setup, meaning setup of the beta Enterprise Frontier Safeguards on Claude Models on Google Cloud (Anthropic managed), takes place in the Claude Console, which you open from the Google Cloud console. It has three parts. You add cloud resources, namely a storage bucket and an encryption key. You then turn on EFS for a workspace. Last, you check the setup. Planning comes before all three, because you can't undo some of the choices.